`-var "review_expiry_days=<days>"` changes review file lifetime when you apply the Terraform file for a Claude Enterprise Frontier Safeguards (EFS) S3 bucket. It accepts 1 to 9999 and defaults to 2555, about 7 years. No other setting is yours to change freely: leave the bucket configuration, bucket policy, key policy, roles and role policies unedited. Ask Anthropic for the time to respond to a case and stay at least 8 days above it, because any object named `review-…` expires even mid-review. A lower number reaches existing files too, so it can expire older ones and remove earlier versions.